**Q: Someone on my team mentioned an Anthropic example for agents that stop narrating. What are its moving parts? We're on Claude Sonnet 5.6.**

The example is "Reminding a quiet agent to send progress updates", and it has two parts. First, it counts silent tool-calling steps, meaning steps in which Claude called tools without a note for the user. Second, it sends a turn-scoped system message that asks Claude for an update.

Progress updates, in beta on the Claude API, are Claude's short notes between tool calls. Claude Sonnet 5.6 writes notes longer than a sentence or two as updates in `thinking` blocks and keeps shorter remarks as `text`. With `display: "updates"` and the `thinking-display-updates-2026-08-18` beta, any `thinking` block with text is an update.